**Q: My cost spreadsheet prices every Claude cache read at 10% of input. Still right?**

Only for some models. A cache read, meaning input served from an existing prompt cache entry, is priced per model:

| Claude model | Multiple of base input price | Price |
|---|---|---|
| Fable 5.2, Mythos 5.2 | 0.025× | $0.20/MTok |
| Fable 5.1, Mythos 5.1 | 0.025× | $0.25/MTok |
| Opus 5.6, Opus 5.5 | 0.05× | $0.20/MTok |
| Sonnet 5.6, Sonnet 5.5 | 0.05× | $0.10/MTok |

MTok means one million tokens. The roughly 0.1× rate in your sheet covers the other models. For those in the table it overstates read costs, so give the spreadsheet a rate per model.